**The "Yes, turn on Code Mode" confirmation**

**Yes, turn on Code Mode** is the option to select when Claude Code asks for confirmation, which it does before your first Code Mode session. Code Mode is an experimental feature, enabled by setting `CLAUDE_CODE_EXPERIMENTAL_CODE_MODE` to `1`, in which Claude writes JavaScript that makes several tool calls in one step. Once you have confirmed, check near the top of the session for the line that means the feature is on:

```text
Code Mode (experimental) is on · this session can be resumed only with Code Mode on
```